When planning how to lay out an agent's cross-session memory in Claude Managed Agents, split the material into numerous small files that each stay focused, and avoid a handful of big documents. No single file may exceed 100 kB (about 25k tokens), and up to 10,000 of them fit in one collection. Those figures are the caps on a memory and on a memory store, respectively, in this beta feature.